# The minimum a Claude batch request must specify

Every request in a Claude Message Batch has to state which model completes the prompt, what the input conversation is, and the most tokens to generate. Those are the required `model`, `messages` and `max_tokens` fields. A request may omit `system`, `thinking`, `stream`, `stop_sequences`, `speed`, `service_tier`, `output_config`, `metadata`, `inference_geo`, `diagnostics`, `container` and `cache_control`, all of which are optional. Both groups of fields belong in the `params` object of each item sent to `POST /v1/messages/batches`.